**Repository questions, PR watching and put-off chores from Slack**

Three kinds of repository work can be passed to Claude without leaving Slack: getting a question about the repository answered in-thread, having a pull request watched, and having a chore that was put off come back as a draft PR. All three depend on an admin having connected GitHub for the channel. Engineers are not the only audience, since anyone with repository questions can use it. The Claude Tag use case is named "Work with GitHub".